**Q: 400 on resume. Stored Claude Fable 5.2 conversation, worked yesterday. Only thing we shipped was a prompt cleanup. Ideas?**

Suspect the prefix check. On Claude Fable 5.2, a request that fails it gets a 400 error, and resuming a stored conversation can fail it if `system`, `tools`, or an earlier message has changed.

A cleanup counts as a change. Roll out all of these to new conversations only:

- text added to the system prompt
- a revised tool description
- lines removed from the system prompt
- lines removed from the notes and rules that your agents carry

If a conversation that is already running needs different instructions, put them in the newest turn. Where mid-conversation system messages are available, appending a system message also works.